**Claude for Excel starts its own conversation**

Claude for Excel begins a conversation of its own, separate from the Claude conversation in which a review was run. In Claude Academy's reserve review workflow, the user bridges the gap with a brief. Before switching to Excel, the user asks Claude for one paragraph containing the sheet references and the formula flags. With the workbook open, that paragraph is pasted into the Claude for Excel sidebar, which gives the add-in what it needs to walk through the fixes.